**Questions about the limits of HIPAA coverage in Claude Enterprise**

The HIPAA-ready Claude Enterprise offering lets an organization process protected health information under a Business Associate Agreement (BAA). The questions below concern cases where it doesn't apply in the way people expect.

*We already have a BAA for the Claude API. Does it cover our Enterprise plan?*
That depends on the signing date. An API agreement signed before December 2, 2025 covers API usage and nothing more, so adding the HIPAA-ready Enterprise plan means signing a new BAA with your Anthropic account team. Agreements signed after that date can cover both together.

*Can every Enterprise organization turn HIPAA on by itself?*
No. For some, the "Enable" button under HIPAA Compliance in organization settings is grayed out. The Primary Owner should hover over it for instructions and, when it points to Anthropic Support, contact Support to request HIPAA.

*Why does our school district see no HIPAA option?*
Claude for Teachers school and district organizations can't use HIPAA configuration, so nothing for it appears under Organization settings > Data and privacy. Their student data falls under the K-12 Terms of Service and K-12 Data Processing Agreement, with FERPA-configured protections.

*What do we give up by bringing Claude Code and Cowork under the BAA?*
When the Primary Owner of a HIPAA-enabled organization applies the HIPAA configuration, the BAA covers Claude Code (local mode), meaning the terminal and the Code tab of Claude Desktop, and Cowork (local mode), meaning Cowork in Claude Desktop. Cloud features such as Claude Code cloud sessions, Claude Code Remote Control, and Cowork in the cloud are then unavailable. The configuration is currently limited to organizations with an Anthropic account team.

*Can the Primary Owner undo that configuration later?*
No, the Primary Owner can't remove it.